**Q: What should I give Claude so that its outbound sales drafts fit how my team sells?**

Give it examples of how your team works. That is the advice of John Albert, a business development rep at Anthropic, in his August 7, 2026 article about his team's use of Claude. His reasoning is that Claude drafts against the context you give it. For outbound work, he says that context can include examples of messages that worked and your ideal customer profile, the description of the customers your team is best suited to pursue.